"Assessment on MCP concepts" is the only quiz in the Claude Academy course "Model Context Protocol: Advanced Topics", and it is labeled "Quiz 1 of 1". MCP in its title stands for Model Context Protocol. Claude Academy lists the quiz at 8 minutes. It follows the final lesson, "State and the StreamableHTTP transport", and the next item after it is the completion badge.